The brief-section-drafter skill, part of the litigation-legal plugin in Anthropic's claude-for-legal GitHub repository, produces first drafts of brief sections in a legal team's house style. For argument sections, its guidance on ordering reads: "Lead with the rule, not the facts (usually — house style may differ)". Claude is therefore told to open an argument with the governing legal rule as its usual practice. The instruction is a default rather than an absolute, since a team's own house style may call for a different order.